**Model pairing and request setup in the nudge example (Python SDK)**

Anthropic's nudge example, an agent loop that reminds an executor model to use the beta advisor tool, runs `claude-haiku-5-5` as executor and `claude-opus-5-6` as advisor. The advisor is one entry in `tools`, next to your own tools, and every request in the loop carries the beta header.

```python
tools = [
    {"type": "advisor_20260301", "name": "advisor", "model": "claude-opus-5-6"},
    # ... your other tools
]
response = client.beta.messages.create(
    model="claude-haiku-5-5",
    max_tokens=4096,
    betas=["advisor-tool-2026-03-01"],
    tools=tools,
    messages=messages,
)
```